# Anatomy of a server-side fallback response in the Claude Messages API

When a request to Claude Fable 5 includes a `fallbacks` list and the `server-side-fallback-2026-06-01` beta header, the API retries a turn blocked by Fable 5's safety classifiers on Claude Opus 4.8. This beta feature is available on the Claude API and Claude Platform on AWS. The response records the retry in three places, shown here with other fields trimmed:

```json
{
  "model": "claude-opus-4-8",
  "content": [
    { "type": "fallback", "from": { "model": "claude-fable-5" }, "to": { "model": "claude-opus-4-8" } },
    { "type": "text", "text": "..." }
  ],
  "stop_reason": "end_turn",
  "usage": {
    "input_tokens": 412, "output_tokens": 264,
    "cache_read_input_tokens": 0, "cache_creation_input_tokens": 0,
    "iterations": [
      { "type": "message", "model": "claude-fable-5", "input_tokens": 408, "output_tokens": 0,
        "cache_read_input_tokens": 0, "cache_creation_input_tokens": 0 },
      { "type": "fallback_message", "model": "claude-opus-4-8", "input_tokens": 412, "output_tokens": 264,
        "cache_read_input_tokens": 0, "cache_creation_input_tokens": 0 }
    ]
  }
}
```

The first place is the `model` field. It names the model that eventually answered, which here is `claude-opus-4-8` even though the request asked for `claude-fable-5`.

The second is the content array. A block of type `"fallback"` sits at each switch point, and its `from.model` and `to.model` values describe a hop that ran and was blocked. Walking `content` and collecting those pairs gives the list of hops for the turn. A turn routed directly to the fallback model, because an earlier turn in the conversation fell back, has no such block.

The third is `usage.iterations`, with one entry per attempt. The Claude Fable 5 attempt has type `"message"` and the fallback attempt has type `"fallback_message"`. Each entry carries `model`, `input_tokens`, `output_tokens`, `cache_read_input_tokens` and `cache_creation_input_tokens`.

The top-level totals work differently. `usage.input_tokens` is counted once for the turn, so it reads 412 rather than the sum of 408 and 412, and `usage.output_tokens` reflects the answer. Exact per-model attribution comes from `usage.iterations`.